Fixing a wrong domain or ID for a Claude Enterprise MCP tunnel begins with a configuration edit that is saved but not yet deployed. The location depends on the deployment tool. A Docker Compose install keeps the settings in `.env` on the first host, where the domain is `TUNNEL_DOMAIN` and the ID is `TUNNEL_ID`. A Helm install keeps them in its values, as `tunnel.domain` for the domain and `tunnel.id` for the ID.